A university registrar's office is setting up Claude Sonnet 4.6 to work through its enrollment software, and the systems administrator needs a starting point for how much the model should reason, plus rules for exceptions. For Claude 4.6 models, Anthropic's May 13, 2026 article "Best practices for computer and browser use with Claude" recommended medium effort as the default. Effort controls thinking depth, and medium gave the best accuracy-to-cost ratio, with enough reasoning to plan multi-step interactions without overthinking. For high-throughput or cost-sensitive workloads it recommended low, which was more accurate than no thinking and used fewer tokens thanks to fewer errors and retries. For complex one-shot tasks that must succeed on the first attempt it recommended high, noting that medium may reach the same eventual success rate if the system supports retries.